**Q: Our self-hosted Claude Managed Agents server runs on `bedrock`. How can agents reach the web there? Creating one with `web_fetch` raised no complaints, so I figured it works.**

The lack of complaints proves nothing here. `bedrock` supports neither `web_search` nor `web_fetch`. Whenever the inference provider or gateway format doesn't support one of these tools, the agent simply runs without it. You receive no error, and the tool remains listed in the agent's definition, so inspecting the definition won't expose the problem either.

To give such agents web access, supply it yourself through a custom tool or an MCP server. Both custom tools and MCP tools are available with every inference provider, including `bedrock`.